**Q: What is Claude Tag, in plain terms?**

Claude Tag is an Anthropic product that brings Claude into chat tools like Slack. You tag @Claude in a thread the same way you would tag a colleague. Claude then picks up the context of the conversation, completes the task it was given, and posts the answer or results back in that thread. One example from Anthropic's August 28, 2026 article on internal use is a product marketer writing, "@Claude, go through this Slack thread and come up with a one pager that [the requester] is asking for." Claude produced the draft from the discussion in that thread.